**Handing time-consuming STAAD.Pro work to Claude**

Defining load cases, extracting data and setting properties repetitively are time-consuming tasks in STAAD.Pro models. A user can have Claude perform such tasks once Claude is able to interact with those models. Bentley Systems Inc. provides that ability through a plugin listed in the Claude marketplace, an MCP (Model Context Protocol) server named the OpenSTAAD MCP Server.